When a server turns down a call with bad arguments, Ingrid's scheduling bot logs the problem and skips to the next tool. The following request to Claude is then rejected, because one tool request has no answer.

Every `tool_use` block from Claude still needs a matching `tool_result`, even when the call failed. In the TypeScript client from the Model Context Protocol (MCP) tutorial "Build an MCP client" (docs version 2026-07-28), `callTool` throws a `ProtocolError` if the server rejects the call or the result doesn't match the output schema. The client answers with a failed result so that Claude can correct the mistake:

```typescript
} catch (error) {
  if (!(error instanceof ProtocolError)) throw error;
  toolResults.push({
    type: "tool_result",
    tool_use_id: toolUse.id,
    content: `Tool call ${toolUse.name} failed: ${error.message}`,
    is_error: true,
  });
  continue;
}
```

The first line of the `catch` block rethrows every other kind of error.